A finance systems developer is connecting an internal billing API to Claude Tag. The API takes a token plus an extra header on every request, and she can't find anywhere to enter that header.

Claude Tag's custom connector form, used for services outside the **Add a connector** list, has five fields:

* **Name:** a label such as "Internal billing API"
* **Credential type:** how the API authenticates
* **Allowed websites:** the API's host
* **Path prefixes** (optional): URL paths that the credential is restricted to
* **Custom headers:** extra headers the API requires beyond the credential

**Custom headers** is shown only for the Bearer credential type. If the billing API expects `Authorization: Bearer <token>`, she selects **Bearer**, and the field appears for her extra header.